Rafael manages bookings for a kayak rental business and wants Claude to follow the same standing instructions in every chat: stay friendly, stick to rentals, and mention life jackets. His developer has been pasting those rules onto the front of each customer's first text.

In the beta Claude Messages API, standing instructions like these can be written as a system prompt, and the place to include one is the top-level `system` parameter. Top-level means that `system` sits in the body of the `POST /v1/messages` request alongside `messages` and `max_tokens`, and not inside a message's `content`.

The developer moves the rental rules into `system` and leaves `messages` for the conversational turns, the `user` and `assistant` exchanges between the customer and the model. The customer's first text then goes in unaltered.